Before a client call, a real estate agent named Luis tries a colleague's new Zoom app that puts his name and job title in the corner of his video. He asks the colleague whether the tag is only on his screen or whether the buyers will see it too, and whether it will show up on their videos.

The buyers will see it, and only on Luis's video. The app uses camera mode of the Zoom Apps Layers API, which overlays content on the user's own camera feed. As the partner-built Zoom plugin for Claude describes it, all participants see camera mode content, but only on the feed of the user running it. Immersive mode, the other Layers API mode, is also seen by all participants, though it controls the entire meeting view rather than one person's video.